Open interest, funding rates and liquidation volumes are examples of crypto derivatives data that can be monitored through a plugin for Claude. The same plugin lets users explore on-chain metrics, a group that includes address distribution, whale tracking and transaction fees. Both sets of data appear in the Claude marketplace description of CoinMarketCap MCP, the toolset behind the CoinMarketCap plugin.